When Claude Code starts, it connects on its own to a Model Context Protocol (MCP) server, on the condition that the server was registered beforehand. The automatic connection therefore follows from a prior step on the command line, in which the developer supplies a server name and a start command. That step is `claude mcp add`:

```bash
claude mcp add [server-name] [command-to-start-server]
```